Where do exported OpenTelemetry spans go, which request headers are attached to each delivery, what do the spans hold, and which workspaces are included? In the Claude API, one object answers these questions for a given OTLP/HTTP target. That object is the `BetaTelemetryDestination`, and a GET request to the beta path `/v1/organizations/telemetry_destinations/{destination_id}`, known as Retrieve a Telemetry Destination, returns it.